An IT operations developer wants a shell script that lets an agent reach a ticket tool without storing any token by hand. In self-hosted Claude Managed Agents, workload authorization grants (beta) have the server fetch an OAuth token per agent. The script adds a `wag` credential to a vault with `POST /v1/vaults/{vault_id}/credentials`:

```bash
curl -sS --fail-with-body "$ANTHROPIC_BASE_URL/v1/vaults/vlt_011CZkZDLs7fYzm3hXhGLUvx/credentials" \
  -H "x-api-key: $ANTHROPIC_API_KEY" \
  -H "anthropic-version: 2026-10-21" \
  -H "anthropic-beta: managed-agents-2026-04-01,self-hosted-2026-12-01" \
  -H "content-type: application/json" \
  -d '{
    "display_name": "Tickets",
    "auth": {
      "type": "wag",
      "mcp_server_url": "https://mcp.example.com/tickets",
      "scope": "tickets:read"
    }
  }'
```

`ANTHROPIC_BASE_URL` points at the team's own server. The `auth` object gives the type, the MCP server's URL and the scope. Both betas appear in the `anthropic-beta` header. If the deployment uses single sign-on, `Authorization: Bearer <token>` takes the place of the `x-api-key` header.